**Enterprise Admin Console for Claude Desktop on 3P**

The Enterprise Admin Console is a way to configure Claude Desktop on third-party (3P) from a web browser. Administrators edit the configuration in their organization's settings on claude.ai, which Anthropic hosts. Each user signs in with a work account, and the app downloads the settings that apply to that user. The deployment needs no MDM (mobile device management) profile and no bootstrap server. An MDM profile that is already on a device can still decide some settings, or keep that device off the console.